Logs from a freight-quoting agent show an odd pattern: on each Claude API request, the count of freshly stored tokens nearly equals the entire conversation. The developer is ready to spend the afternoon comparing request bodies.

That count is `usage.cache_creation_input_tokens`, the tokens written by prompt caching. When it is near full conversation size on every request, either the prefix is being rewritten upstream of the `cache_control` breakpoint, or the cause is one that payload diffing and cache diagnostics (an opt-in server-side comparison, where the platform has it) cannot localize.

Rule out the two show-nothing cases first:

1. **The model.** With thinking enabled on a model that strips prior-turn thinking blocks, invalidation is server-side.
2. **The turn shape.** One turn appending more than 20 positions (parallel tool-call runs collapse to one) pushes the previous entry out of the 20-block lookback window.

If neither applies, diff the payloads.